An artifact, in the Claude apps, is something a person makes by describing it to Claude. A dashboard and a pricing calculator are two examples that Anthropic gives. Artifacts can use live data, and a user can ask Claude questions inside them. They can also be installed as apps on Mac or Windows.